**Q: Internal sites in Claude Desktop 3P's built-in browser: does Claude always prompt?**

For a site on your private network, Claude Desktop asks the user before each action, with four exceptions:

- The user adds the site under **Allowed sites** in settings.
- In a thread of a project with a project chat, the user chooses **Allow for this session** (20.12914.0 or later).
- A Code session on the device stops asking after **Allow for this session** or in bypass permissions mode (19.28495.1 or later).
- The user picks **Always allow** on the question in a Code session (20.12914.0 or later).

The last three work only for certain kinds of address. None of the four applies where the admin sets `mcpPersistentAlwaysAllowEnabled` to `false`. In a scheduled task's run, only the bypass permissions case can apply.